A podcast network is adding its third hosted agent, this one to write show notes. The developer's setup script builds a fresh sandbox definition for every agent, and three nearly identical definitions are starting to pile up.

Claude Managed Agents keeps two configurations apart. The agent config holds the tools, skills, model and system prompt. The environment config describes the sandbox in which the agent's tools execute, and environments are shared across agents. One environment can therefore serve the transcription agent, the clip-finding agent and the new show-notes agent alike.

Before creating anything, the developer should check whether an existing environment suits the new job. If it does, the show-notes agent's sessions can run in it. One thing to confirm is that every external host the new job uses is reachable under that environment's networking choice.